**One of my MCP tools has its description cut at 4,096 characters in Claude Code, though I expected the bigger allowance. When does that happen?**

The larger default of 16,384 characters is only for tools that Claude loads through tool search, the feature that defers MCP (Model Context Protocol) tool definitions until needed. Any tool that isn't deferred loads upfront and stays under the shorter limit, 4,096 characters by default. Examples include tool search being off, the tool's server being exempt from deferral, and the tool being marked to load upfront, as in this `tools/list` entry:

```json
{
  "name": "search_tickets",
  "description": "Searches the ticket tracker by keyword",
  "_meta": {
    "anthropic/alwaysLoad": true
  }
}
```